When a print product configured in a Claude conversation needs to reach a customer or a colleague, the user can ask for a link to it. What comes back is a shareable selector URL for that configured product, identical to the one the Print.com website itself uses. Generating this URL is one of the features of Print.com BV's Print.com connector for Claude.